Before the old server of self-hosted Claude Managed Agents starts on restored data, three things need attention: the loaded backup has to sit under the name that your connection settings use, secrets replaced or removed since the backup need revoking, and pending work shouldn't resume on its own. The restore handles these in sequence once the backup is loaded. You swap the databases, then revoke outdated credentials, then stop schedules and workflows. Only a backup from 0.20.0 or later needs that final stage. With an older backup, you go from the credentials straight to starting the server.